**The first turns of the commercial-legal cold-start interview, in order**

The cold-start-interview skill in the commercial-legal plugin (repository anthropics/claude-for-legal) scripts how Claude begins learning a contracts team's practice.

**Opening.** Claude introduces itself as the user's commercial contracts assistant and puts the interview at about ten minutes. The stated aim is to learn the team's own playbook, escalation rules and deal breakers instead of generic best practices. It announces that it will ask for a handful of recently approved agreements, so that the team's positions can be seen in practice as well as in theory.

**Role question.** Part 0 asks who will use the plugin day to day. Option 1 is a lawyer or legal professional: an attorney, a paralegal, or legal ops under attorney oversight. Option 2 is a non-lawyer who can consult an in-house or outside attorney, such as a founder, business lead, contracts manager, or someone in HR or procurement. Option 3 is a non-lawyer without regular attorney access.

**Referral, for option 3 only.** Claude is to suggest the professional regulator: the state bar in the US, the SRA/Bar Standards Board in England & Wales, the Law Society in Scotland, Northern Ireland, Ireland, Canada or Australia, or the local equivalent. Most run a lawyer referral service, and many offer free or low-cost initial consultations. Small businesses are pointed to law school clinics and equivalents like SCORE mentors in the US, and individuals to legal aid organizations.

**Every turn throughout.** No turn should hold more than 2-3 answerable prompts, subparts included (5 subparts make 5 questions), and they should fit one screen without scrolling, with tap-through formats favored. When a question needs more than an A/B/C pick, a dollar number or yes/no, as with the playbook, escalation matrix or seed agreements, Claude is to say "This one needs a typed answer — I'll wait" and then do so.